An IT administrator keeps an inventory of what each Claude add-on contains, and he has to fill in the row for the one that connects to Workday. What comes in the package?

The Sana from Workday plugin includes five skills, which its Claude marketplace listing shows under "What's included":

- `using-workday-design`, the shared look-and-feel for rendering Workday data as a page
- `workday`, an HR assistant for questions about the user's employer, workforce, or HR
- `workday-agent-dialogue`, used after Workday routing has selected an agent and before the agent message is sent
- `workday-onboard`, which builds the personal Workday onboard card
- `workday-tools-only`, for Workday sessions that have tools but cannot read MCP resources

Each of the five skills carries a description of its purpose or of when to use it. He should also record that the plugin's capabilities depend on the organization's entitlements and configuration.